`["code_execution_20260120"]` is the default value of `allowed_callers` on Claude's web search tool in `web_search_20260209` and later versions. With that default, search runs from inside code execution, which is how dynamic filtering (code that filters results before they reach the context window) works. The API provisions the code execution needed for the request automatically, so you don't have to list the code execution tool in `tools`. Code execution calls made this way incur no additional charges beyond standard token costs.